Claude Fable 5.2 sometimes ends a turn while work remains on a long, multistep task. The early ending takes three forms: the model lists what is left to do, offers to continue, or stops at an ordinary obstacle such as a timeout. The effort level, the setting that governs how much the model thinks and how many tool calls it makes, affects the frequency. Early stops are more common at `low` and `medium` effort.